AI Fluency for pK-12 Train the Trainer, on Claude Academy, comes with a recommendation for future facilitators: complete the course AI Fluency for pK–12 Educators before leading the workshop. Doing so lets an educator build personal fluency with the 4D Framework (Delegation, Description, Discernment, and Diligence) ahead of guiding colleagues through it.